A backend engineer at a logistics company is writing a small client that reads and changes how Zoom Phone extensions treat incoming calls. He needs to know which URLs to call, and whether reading settings uses the same path as writing them.

The Zoom Plugin, a partner-built Claude plugin in the anthropics/knowledge-work-plugins repository, answers this in its phone skill reference, `call-handling-patterns.md`. It lists three endpoints in the call handling family:

```
POST /phone/extension/{extensionId}/call_handling/settings/{settingType}
PATCH /phone/extension/{extensionId}/call_handling/settings/{settingType}
GET /phone/extension/{extensionId}/call_handling/settings
```

Each path identifies the extension through `{extensionId}`. The read path differs from the two write paths: `POST` and `PATCH` end in a `{settingType}` segment, while `GET` stops at `/settings` and takes none. His client should therefore append the setting type only when it builds a `POST` or `PATCH` URL.